Cutting a $60 token bill to $30 without changing models is possible for a Claude Haiku 5.5 job billed at base input and output prices. It makes no difference whether most of that spend comes from long prompts or from long responses, because both kinds of token are reduced by half. The saving comes from sending the requests through the Batch API, which carries a 50% discount on input and output.